The system prompt is the control for how readily a supported model such as `claude-opus-5-6` calls tools on Model Context Protocol (MCP) servers connected through the MCP connector. Once a server is attached with this beta Messages API feature, the model calls a tool when the user's request maps to the tool's described capability. Instructions in the system prompt let the developer steer how readily that happens.